**Q: One of my reps wrote "budget approved" in a HubSpot note. Can lead-triage spot that just from the contact fields it pulls?**

No, it has to read the note itself. According to the HubSpot reference for the lead-triage skill in Anthropic's small-business plugin, note bodies in HubSpot are engagements, and they never arrive with the contact property pull. The contact field `num_notes` only shows that a note exists, so it works as a pre-filter and nothing more.

The skill's +15 urgency signal, triggered by "urgent," "ASAP," "deadline" or "budget approved," cannot fire unless the note bodies are actually read. To read them, the skill follows the contact → notes association and reads the `hs_note_body` field.